A procurement software company sells to a holding group, three of its subsidiaries and several government agencies. To save time, its developer looks up only the parent and copies the result to the rest. She also pulls domains from sign-up emails, some of which end in `gmail.com`.

Both shortcuts break the rules for matching against Anthropic's zero data retention (ZDR) eligibility list, the file that Claude Platform customers use to check which of their own end customers are eligible for ZDR. The match uses each company's primary domain, and personal email domains such as `gmail.com` are ignored. Every legal entity is checked separately, subsidiaries and government agencies included.

So she runs one check for the holding group, one per subsidiary and one per agency. Finding the parent on the list doesn't cover the related entities unless Anthropic confirms that in writing.